Subtitles for a documentary were due on Friday, so an administrator at a film-localization studio brought a halted subtitling agent back to work. By the next day the agent had stopped again, although nobody on the team had touched it.

The studio's self-hosted Managed Agents server runs risk detection, whose checks review agent sessions and can pause agents under the "Pause agents automatically" rule. Clicking **Resume** gets the agent running, but it doesn't exempt the agent from that rule. While the agent still meets the rule, the next check can pause it again.

The studio should therefore compare the agent with its "Pause agents automatically" rule instead of treating the second pause as a fault. Only an administrator can resume an agent that risk detection or an administrator paused.